**Q: Where does the clinical-trial-protocol skill write the assessments part of a protocol, and how long is it meant to be?**

The clinical-trial-protocol skill in Anthropic's life-sciences GitHub repository generates that part in its Step 4 subskill, whose instructions are in `references/04-protocol-operations.md`. The part is protocol Section 8, "Study Assessments and Procedures," and its target length is 800 lines. Section 8.1, Efficacy Assessments, is allotted 100 lines. Section 8.2, Safety and Other Assessments, gets 200 lines, and Section 8.3, Adverse Events and Serious Adverse Events, gets 300 lines. Step 4 writes Sections 8-11 of the protocol to `waypoints/04_protocol_operations.md`.